A consultant has a first call tomorrow with a company she had never heard of until this week. She wants a quick picture of what it does, how large it is and how long it has been around.

The RocketReach connector, which she can add from the Claude marketplace, gets company profiles within the conversation. A profile includes the company's description, industry, employee count, revenue, founded year, tech stack and social links. Description and industry tell her what the business does, employee count and revenue show its scale, and founded year gives its age. The tech stack shows the technologies it uses, and the social links give her somewhere to read further. Among the connector's tools is one named `company_lookup`.